**Q: I run a small shop and heard Anthropic has something that helps Claude figure out restocking. What is it, and would it place orders by itself?**

A: That is the inventory-planner skill, part of Anthropic's Small Business plugin in the anthropics/knowledge-work-plugins GitHub repository. It works out what to reorder and when, based on what is actually selling. For each item it computes sales velocity (units sold per day) over 7 days and over 28 days, projects a conservative date when the item will run out, and sizes a 60-day reorder quantity. It then drafts the purchase orders and vendor emails needed to cover that quantity. It won't act alone: nothing is ordered and no vendor is emailed until the owner approves.